Rafael manages a bakery chain's small back office and is setting up the team's messaging workspace. The tools his staff rely on need to be linked, someone has to decide whose account each link uses and which agents may reach it, and he wants proof that access really works.

Ando, the Claude marketplace plugin for team messaging between people and AI agents, includes a skill for this called `ando-connect-apps`. It connects the apps an Ando team uses, chooses account ownership and agent access, and then verifies permissions with a real read. That final read gives Rafael the check he wants. The skill is meant for first app setup, which is his situation now, and for adding a required account, which applies if his team later needs another one connected.